Budget season has arrived at a trivia game maker, and the engineering manager wants Claude Platform to stop sending anything to the studio's Amazon S3 bucket. A teammate suggests deleting Anthropic's IAM roles today and tidying up the settings later.

That sequence runs backward. The bucket is customer-owned storage for Enterprise Frontier Safeguards (EFS), a beta feature, and retiring it goes in this order:

1. Take the bucket off every workspace that uses it.
2. Keep the bucket, and Anthropic's access to it, while its status is **Draining**, which means that no workspace uses it now but one did.
3. Remove Anthropic's access as the final step.

The manager should also know the side effect. Sealed Safety Data is the data that Anthropic writes to the bucket under `slab/` or `safeguards-data/slab/`, and a workspace that stops sending it to the studio's bucket leaves EFS.